Savings of $2 USD on input, $10 USD on output, and $0.05 USD on prompt cache reads, each per million tokens, come from leaving Claude Fable 5.1 or Claude Mythos 5.1. Those models charge $10, $50, and $0.25, while their successors charge $8, $40, and $0.20. The successors offer a default context window of 1M tokens and an output ceiling of 128k tokens per request. They are Claude Fable 5.2 and Claude Mythos 5.2, and the cache read figure is theirs, not a price for all models.